Every request to the MCP Inspector's `mcpdo` connection daemon (Inspector v2) must carry a bearer token, so later commands need a place to find it. The daemon publishes the token at startup in a mode `0600` file in the daemon directory, called `mcpdod.token`. A clean shutdown deletes that file, and after a crash the replacement daemon writes a new token. The file's permissions are the trust boundary: any process with your UID that learns the daemon directory can read the token, even in private mode (`mcpdo private`).